**Newbie question: in the Claude Agent SDK, do I just have to wait and hope Claude picks my skill, or can I trigger it myself?**

You can do either. An Agent Skill (a `SKILL.md` file of instructions that extends Claude) has two invocation paths in the Claude Agent SDK.

The first is model-invoked. Claude looks at the context and decides on its own when a skill applies, with no explicit instruction from you.

The second is user-invoked. You dispatch the skill directly by sending `/<name>` in a prompt, replacing `<name>` with the skill's name. For a skill named `pdf`, that means sending `/pdf`.

Direct dispatch suits cases where you already know which skill should run, while model invocation leaves the choice to Claude based on the request.